**`TeamCreate` and `TeamDelete` in Claude Code agent teams**

`TeamCreate` and `TeamDelete` were agent teams tools that Claude Code 2.1.178 removed on June 15, 2026. In their place, every session got one implicit team, provided this variable is set:

```
CLAUDE_CODE_EXPERIMENTAL_AGENT_TEAMS=1
```

Teammates are spawned directly through the Agent tool's `name` parameter, and no setup step is needed. The Agent tool continued to accept `team_name`, but the parameter became ignored.